`anthropic.usage.compaction.input_tokens` and `anthropic.usage.compaction.output_tokens` are `int` attributes on the `anthropic.messages.create` OpenTelemetry span, which the Claude API and the Anthropic SDK emit for a Messages API request. They count the input and output tokens of the request's compactions, and the input count includes cache reads and writes. These tokens are not part of `gen_ai.usage.input_tokens` or `gen_ai.usage.output_tokens`. Both attributes are absent when the request has no compaction.